Letting users verify where an AI-generated answer came from is the reason citations appear in the responses of one conversational answer engine. That engine combines large language models with information drawn from the internet, aiming to give answers that are comprehensive and relevant to the context of the query. The startup behind it was founded in 2022 and is called Perplexity, a company that Anthropic profiled in a customer story about its use of Claude models.